**`memory_store_id` in a dream's `memory_store` input**

`memory_store_id`, inside the `memory_store` entry of `inputs`, identifies the memory store that a dream reads. A dream is an asynchronous job, created with the Claude API's beta endpoint `POST /v1/dreams`, that produces a reorganized version of that store from past sessions. The ID has the form `memstore_...`. Two conditions apply to the store: it has to be in the same workspace as the dream, and it must not be archived.

```json
{"type": "memory_store", "memory_store_id": "memstore_..."}
```